**Building a "Try again" button for linking**

A product that offers another attempt after a denied link has to restart the approval step. In the Claude Platform OAuth linked billing beta, an `access_denied` result leaves no connection between the customer's Claude organization and the app's user profile, so the person must approve again. The button should therefore have the app make a new pushed authorization request and send the person to approve with it.